Seeing how one's position on AI changed over a course requires a record of where it began. In "AI Fluency for Creative Work" on Claude Academy, creators write that record during the first lesson, ahead of working through the rest of the material. When they reach the final lesson, they look back at their notes to find what is different. The exercise that produces these notes is called the "Starting Position Snapshot."